`enterprise-devops`, the advanced example in the plugin-structure skill of Anthropic's plugin-dev plugin for Claude Code, layers its security automation across several hooks rather than relying on one. The example lists three of them: secret scanning before writes, permission validation on session start, and configuration auditing on completion. Its `hooks/hooks.json` runs `scan-secrets.sh` on `PreToolUse` for the Write and Edit tools, `validate-permissions.sh` on `SessionStart`, and `check-config.sh` on `Stop`.